**Writing a Claude skill from a blank page feels daunting. Is there some tool that can draft it for me, or look over one I've already written?**

There is, and it is itself a skill, called skill-creator. It comes built into Claude.ai and is also available for Claude Code. Given a description, skill-creator can generate a skill, and it can also review skills and offer recommendations. Anthropic's Complete Guide to Building Skills for Claude suggests a prompt for each job. To build one, say "Help me build a skill using skill-creator". To validate a skill you already have, ask "Review this skill and suggest improvements", and skill-creator can assess it.